A researcher exports the history of a week-long literature-review session and notices that the file stops partway. Her script made one request and saved what came back.

The beta List Events endpoint of Claude Managed Agents, `GET /v1/sessions/{session_id}/events`, returns results in pages. The response's `next_page` field is an opaque cursor, and she passes it unchanged as the `page` query parameter to get the following page:

```bash
curl -G https://api.anthropic.com/v1/sessions/$SESSION_ID/events \
    --data-urlencode "page=$NEXT_PAGE" \
    -H 'anthropic-version: 2026-10-21' \
    -H 'anthropic-beta: managed-agents-2026-04-01' \
    -H "Authorization: Bearer $ANTHROPIC_API_KEY"
```

Here `$NEXT_PAGE` holds the value from the previous response, for example `page_MjAyNS0wNS0xNFQwMDowMDowMFo=`. Her script appends each response's `data` array and repeats the call. When `next_page` is null, there are no more results and the loop ends.